**Is there an endpoint to check whether a fallback credit token is still valid, or to cancel one? Could I test it through token counting?**

Neither is possible. No Claude API endpoint reads or revokes a fallback credit token, the value that a refusal can return in `stop_details.fallback_credit_token` for a retry on another model. Token counting won't help as a test, because it rejects the token field, so leave that field out when you count tokens. Outside message threads, the token is stateless: the API stores nothing about it. It stops working 5 minutes after the refusal, which you can track yourself from the time of the refused response. Fallback credit is a beta feature.